diligence-issue-extraction, a skill in the corporate-legal plugin of Anthropic's claude-for-legal repository, gives standard checks for employment and litigation documents. For employment, it covers change-of-control severance triggers (parachute cost), key employee retention risk, pending employment litigation, and classification risk from contractors who look like employees. For litigation, it covers pending matters and reserves, threatened claims, regulatory inquiries, and pattern litigation such as consumer class actions.